The Legal Productivity Plugin's quick start, in Anthropic's anthropics/knowledge-work-plugins repository, consists of three steps. Step one is installing the plugin. Step two is configuring the playbook, the organization's standard legal positions, in a local settings file called `legal.local.md`. Step three is connecting the team's existing tools through MCP (Model Context Protocol), which is how the plugin works best.